**Will `nohup` or `tmux` save a job from the Claude Desktop SSH time limit?**

*I always have Claude launch long builds under `nohup` or in `tmux`, since those survive disconnects. So the host's no-connection limit can't touch them?*

Don't count on it. The limit is how long a host lets Claude Desktop's remote server run with no connection from Claude Desktop. When it is reached, the remote server stops and ends its Claude Code engines and nearly all of what those engines started. That includes a `tmux` server or a `nohup` job that Claude launched.

Two things are left alone: Claude Desktop's terminal tabs, and whatever you started from a login outside Claude Desktop. A build that you start yourself from a separate SSH login isn't ended by the limit.